**Q: I assume the Zoom plugin's zoom-apps-sdk skill has trigger phrases for troubleshooting, not just for feature names. True?**

Yes. Among the triggers that the zoom-apps-sdk skill in the Zoom plugin for Claude lists are the troubleshooting phrases "blank panel" and "domain allowlist". Others describe the kind of app, such as "zoom app" and "in-meeting app", or name features: "layers api", "immersive mode", "camera mode", "collaborate mode", "in-client oauth" and "zoom mail". Two triggers are code identifiers from the Zoom Apps SDK, "runningContext" and "zoomSdk". For help with authentication flows, the skill points to a separate skill called zoom-oauth.